**Jotform tools beyond forms and submissions**

The Jotform connector for Claude reaches past form building and submissions. Its marketplace listing also names these six tools:

- `create_app`
- `edit_app`
- `download_app_mobile_export`
- `create_sign_document`
- `generate_qr_code`
- `get_embed_code`

Three of the names refer to apps, while the remaining three refer to a sign document, a QR code and embed code.